# Briefing: configuring the Anthropic Computer Use Demo at launch

**Subject.** The Anthropic Computer Use Demo in anthropics/claude-quickstarts is a Docker container in which Claude controls a desktop. Its README configures each launch with `docker run` flags: `-e` sets an environment variable, `-v` mounts a host path and `-p` publishes a port.

**Claude API credentials.** One variable carries the credential. `ANTHROPIC_API_KEY` is exported on the host, using a key found in the Claude Console, and forwarded to the container.

**Screen size.** Two optional variables, `WIDTH` and `HEIGHT`, set the screen dimensions. This command is the standard Claude API launch with a 1920 by 1080 screen added; removing those two lines gives the basic launch:

```bash
docker run \
    -e ANTHROPIC_API_KEY=$ANTHROPIC_API_KEY \
    -v $HOME/.anthropic:/home/computeruse/.anthropic \
    -p 5900:5900 \
    -p 8501:8501 \
    -p 6080:6080 \
    -p 8080:8080 \
    -e WIDTH=1920 \
    -e HEIGHT=1080 \
    -it ghcr.io/anthropics/anthropic-quickstarts:computer-use-demo-latest
```

**Bedrock with explicit keys.** The README's second Bedrock option also passes its credentials as variables. It uses an access key and secret, supplying `AWS_ACCESS_KEY_ID`, `AWS_SECRET_ACCESS_KEY` and `AWS_SESSION_TOKEN` alongside `API_PROVIDER=bedrock` and `AWS_REGION=us-west-2`. The README marks the other Bedrock option, an AWS profile with the host's credentials file, as the suggested one.

**Saved settings.** Settings like the API key and the custom system prompt are written to `~/.anthropic/` in the container. To carry them over between runs, mount that directory with `-v $HOME/.anthropic:/home/computeruse/.anthropic`. The Claude API command above and both Bedrock commands include this mount.